**Start a new session now, rebuild an image later**

Right after copying is switched on for self-hosted Claude Managed Agents on Kubernetes, any session with an existing sandbox carries on without it, and only a newly started session can move files for the preview Files API. The second obligation returns at each upgrade. Sandbox pods are unable to start unless the copying container's image has been built from the new archive, so each release needs another build of `cma-filesync`.